To cut wasted tokens in a Claude Opus 5 agent without giving up quality, look for verification demands in the prompt and delete them. Typical examples tell the model to "use a subagent to verify" or to "include a final verification step for any non-trivial task." Also inspect the agent harness, the surrounding code that drives the model, for older scaffolding that inserts its own verification stages. Because Claude Opus 5 already verifies what it produces without being asked, these additions push it into checking more than needed, a behavior known as over-verification.